**Deferred tools and preserved thinking: do unused ones matter?**

Not while they stay unreferenced. On Claude models with preserved thinking (Claude Opus 5.6 and Claude Haiku 5.5 are two), the Claude API's prefix check compares `system`, `tools`, and earlier messages with what came before each thinking block when Claude produced it. A tool marked `defer_loading: true` doesn't count as a change as long as nothing has referred to it. The reason is that such a tool isn't in Claude's context until something refers to it.

Keep the condition in mind: the exception is for deferred tools that nothing has referred to. For ordinary entries in `tools`, a change as small as one word of a description fails the check.